Global and regional are the two endpoint types that Amazon Bedrock offers for Claude in Amazon Bedrock. A global endpoint routes dynamically across all available regions for maximum availability, and it carries no pricing premium. A regional endpoint resolves to the single AWS region you specify and is meant for data-residency requirements. Regional endpoints are priced 10 percent above global endpoints.